**Q: `claude plugin validate` says `takes a source the scan can read` on my Claude Code mod. I wrote `let count = atom(...)`. What's wrong?**

The `let` is the cause. `atom` defines a `$.state` value and its default, and its result has to be held in a `const`; declaring it with `let` produces exactly that failure. While you're there, check the first argument. The validator reads `plugin` and `key` straight from your source code, so both must be written as string literals. A form that passes both rules:

```javascript
import { atom } from 'claude-code'

const count = atom({ plugin: 'hello-tabs', key: 'count' }, 0)
```